**How to work through a Claude 101 lesson**

Claude 101 is Anthropic's course on Claude Academy about collaborating with Claude, its AI assistant. These steps use the first lesson, Orientation, as the example.

1. **Sign in first.** Claude is available right on the lesson page, starting with the very first lesson, but only for learners who are signed in.

2. **Read the lesson's goals.** Orientation takes about 5 minutes and has two. By the end, you should be able to explain how the course can help you do more with Claude, and you should have set a goal for what you want to do with Claude.

3. **Watch the video.** Every lesson in the course has one, and its job is to bring the concepts to life. In Orientation it is a 3-minute welcome from Anthropic's education team.

4. **Continue with the written lesson.** Each lesson pairs its video with text that carries on working through the ideas.

5. **Use Claude on the page.** Working with Claude as you study helps you get more out of the material, and it means you learn about Claude by working with it.

6. **Choose when to move on.** The course is self-paced. You can go through all of it in one sitting, or you can slow down: let an idea sink in, try it on your own work, ask Claude about it, and start the next lesson when you feel ready.